Two requests land in the same morning at a company that makes inventory software for hardware stores. A sales engineer wants a whole Claude-powered application that she can deploy. A backend developer, whose service already exists, wants sample code he can reproduce inside it. Their manager is about to send both of them the same link.

Each request has its own Claude Platform resource. The sales engineer needs the Quickstarts, which are deployable applications built with the Claude API, kept at https://github.com/anthropics/claude-quickstarts. The backend developer needs the Claude Cookbook, which holds replicable code samples and implementations at https://platform.claude.com/cookbook.

The difference lies in what each one hands over. A Quickstart is an application to deploy, while the Cookbook supplies samples and implementations to replicate. The manager sends the GitHub link to her and the Cookbook link to him.